Right after her team placed an internal gateway in front of Amazon Bedrock, a data engineer finds that her Claude Code turns stop with an error and never try again:

```text
Bedrock streaming response has content-type "text/event-stream"; expected "application/vnd.amazon.eventstream".
```

She wonders why a response that succeeded is being thrown away. Amazon Bedrock streams its responses as `application/vnd.amazon.eventstream`, a binary event-stream format. When a successful Bedrock streaming response reports any other content-type, Claude Code rejects it instead of decoding a body it can't read, and it doesn't retry the request.

The error points at the middle of the route. A gateway or proxy between Claude Code and Bedrock is transforming the response body or its `Content-Type` header, so the newly added gateway is the place for her team to look, and it must pass the stream through unmodified.